**Can I make Claude's web search stick to particular websites instead of the whole internet?**

Yes. Add the `allowed_domains` field to the schema that enables Claude's built-in web search tool, and searches are limited to the domains you list. This Python example from the Claude Academy course "Claude with Google Cloud's Vertex AI" restricts Claude to nih.gov:

```python
web_search_schema = {
    "type": "web_search_20250305",
    "name": "web_search",
    "max_uses": 5,
    "allowed_domains": ["nih.gov"]
}
```

The value of `allowed_domains` is a list of domain strings. The other three fields, `type`, `name` and `max_uses`, are the required ones and stay in place. Include this schema in your request's tools list just as you would the unrestricted version.